**Our eval runner pastes the agent's instruction file into the system prompt, while the production Claude app discovers it as a skill. A teammate says the eval is invalid. Right?**

Not invalid, but it answers a narrower question. Appending a skill or instruction file directly to the system prompt isolates the content: is the text good once the model has it? Loading the file through the app's real skill-discovery path tests that and one more thing, namely whether the model finds the skill and uses it.

Both setups are valid for an eval hillclimb, and they measure different things. Decide which question you want answered before iterating, then make the eval runner match that choice. If you care about discovery, your current runner does not test it and needs to load the file the way production does.